Booking tools in a veterinary-clinic scheduling agent on Claude Opus 5.5 make its developer nervous about resending saved conversations, so she builds a filter that drops only the tool for cancelling appointments. Her test concerns preserved thinking: the Claude API ties each `thinking` block's `signature` to the `system` prompt, the tool set and the earlier messages, and it verifies that record when the block is sent back.

Her filter would ruin the measurement. Tools belong to the compared prefix, and taking out a single one turns every replayed request into a `tool_set_changed` break. She should send the `tools` array exactly as captured and set `tool_choice` to `none`. That parameter is not part of the comparison, so it blocks all tool calls while leaving the check undisturbed. The Python probe `drop_block_probe.py` already does this on each request that declares tools.